The `tabs` and `tabGroups` permissions are both required to install and use the Claude in Chrome browser extension. `tabs` lets Claude open, close, and switch between browser tabs while completing tasks. `tabGroups` lets Claude organize the tabs it opens into a separate group with a different color, so the user can easily tell which tabs Claude is using and which belong to personal browsing.